Reviewing GitHub pull requests and monitoring repositories are the jobs of two Anthropic features that a Claude Enterprise organization can't use with the HIPAA configuration applied. That configuration is the organization setting that brings Claude Code (local mode) and Cowork (local mode) under the Business Associate Agreement with Anthropic. The pull request feature is Claude Code Review, the managed monitoring service is Claude Security, and no setting enables either one while the configuration is in place.